Even when locked to a single workspace ARN with `aws-external-anthropic:*`, an IAM role on Claude Platform on AWS can join its workspace to a telemetry destination, or remove it, provided it has the destination's ID. What it loses are the account-scoped telemetry destination actions and the encryption key actions. Attaching a previously registered encryption key to its own workspace remains possible, because that change goes through `UpdateWorkspace`.